Sourcegraph's plans, as recorded in Anthropic's case study, were to integrate Claude for Work further across its teams and into its workflows. The company also sought to explore new AI capabilities, strengthen its partnership with Anthropic and keep its focus on open-source sustainability and community engagement. Open Source Community Manager Justin Dorfman said, "we look forward to pushing the limits of Claude 3.5 Sonnet to deliver high-value action items for our product team."